**Should I run keyword-intent after the content brief is written, as a final check?**

The recommended timing is earlier. Automations.app's listing for its Keyword Research Skills plugin in the Claude marketplace says to use keyword-intent before choosing a landing page or briefing content. The skill classifies keyword intent, which is what a searcher wants from a query, using three things: SERP evidence (evidence from search engine results pages), mixed-intent flags, and page-format recommendations. Running it first means you have the intent classification in hand when you pick the landing page or write the brief.